**Checkmarx and the Hybrid Approach to Code Security**

Checkmarx is an application security platform. Security teams and development teams use it to find vulnerabilities, decide which ones matter most, and fix them before code ships. On the Claude Marketplace, the company's listing carries the label "AI-native Application Security" and marks the product as powered by Claude, Anthropic's AI model. The same listing gives a sense of scale: it says that Checkmarx scans trillions of lines of code each year.

Claude supplies the reasoning in three parts of the platform. The first is Checkmarx Fusion, described as a hybrid code security engine. The other two are agents: Triage Assist, which handles prioritization, and Remediation Assist, which handles fixes.

The detection stage shows what the hybrid design involves. Detection is the job of Checkmarx Fusion SAST, where SAST stands for static application security testing, the analysis of code without running it. Fusion SAST brings two methods together. One is deterministic scanning, meaning scanning that gives the same result for the same input. The other is Claude's reasoning. Checkmarx's listing claims that the combination discovers "the most comprehensive set of vulnerabilities that are exploitable." That phrase is the listing's own description of the product, and its emphasis falls on exploitable vulnerabilities, those that an attacker could actually use.

Of the platform's three stated purposes, Fusion SAST covers finding, while Triage Assist and Remediation Assist cover prioritizing and fixing.